**If I set `betas` on an Anthropic organization webhook resource, I don't have to include the webhooks beta value myself, correct?**

Correct. For `anthropic_beta_organization_webhook` in the Anthropic Terraform provider, the value `webhooks-2026-10-07` is always sent in the `anthropic-beta` header. The optional `betas` argument, a List of String, holds extra values to send in that header. They are added on top of `webhooks-2026-10-07` and on top of whatever the provider's own `betas` setting contains, so the resource's list only needs values beyond those two sources.